**Q: Where does `mobilertc.aar` fit? Zoom Meeting SDK, Android.**

It belongs to the SDK facade layer. The Android architecture guide in the partner-built Zoom plugin, part of Anthropic's knowledge-work-plugins GitHub repository, splits a Zoom Meeting SDK app into four layers and defines the facade as the `mobilertc.aar` interfaces and controllers. The other three layers are the app UI layer (an Activity, Fragment or Compose wrapper), the meeting orchestration layer (a state machine for init, auth, join and start), and the backend signing service, which issues short-lived signatures or JWTs. Of those four, the SDK facade is the layer that the guide ties to `mobilertc.aar`.